**`allowed_callers` and `tool_choice`**

`allowed_callers`, which lists the contexts that can call a Claude API tool, acts in two places. It controls how the tool is presented to the model, and it is validated against the `tool_choice` of the request. A model that supports programmatic tool calling, such as `claude-opus-5-6`, is strongly guided to respect the list. The API does not use the field to block direct calls, so a client should stay ready for a direct `tool_use` block on any of its tools.

```json
"allowed_callers": ["code_execution_20260120"]
```